**Keeping a drafting agent off the web**

A museum's education developer, Tomás, has one agent that gathers vetted facts and another that writes exhibit captions. The caption writer keeps bringing in material from its own searches, and the line "please don't search" in its prompt feels flimsy to him.

Claude Managed Agents (beta, `managed-agents-2026-04-01`) handles this in the tool configuration. Tomás gives the writer the agent toolset, `agent_toolset_20260401`, and switches off both web tools, `web_search` and `web_fetch`, in its `configs` list. In Python:

```python
writer = client.beta.agents.create(
    name="caption_writer",
    model={"id": "claude-sonnet-5-5"},
    system="You write exhibit captions from the facts you are given.",
    tools=[
        {
            "type": "agent_toolset_20260401",
            "configs": [
                {"name": "web_search", "enabled": False},
                {"name": "web_fetch", "enabled": False},
            ],
        }
    ],
    betas=["managed-agents-2026-04-01"],
)
```

With both entries at `"enabled": False`, the writer has no web access, which keeps its captions grounded in the findings handed to it instead of whatever a fresh search returns.